**Briefing: Sandbox and Domain Tools in the Mailtrap Plugin**

**What it is.** Mailtrap appears among the plugins in the Claude marketplace on claude.com, where its stated purpose is to send emails and manage templates using Mailtrap. Its tool list reaches beyond those two activities. Of the 23 tools that its MCP (Model Context Protocol) server lists, 15 concern either the sandbox, which is Mailtrap's email testing environment, or sending domains.

**Sandbox projects, three tools.** Projects can be listed, created and deleted with `list-sandbox-projects`, `create-sandbox-project` and `delete-sandbox-project`.

**Sandbox inboxes, five tools.** This is the largest of the sandbox groups. It consists of `create-sandbox-inbox`, `get-sandbox-inbox`, `update-sandbox-inbox`, `delete-sandbox-inbox` and `clean-sandbox-inbox`.

**Sandbox messages, three tools.** Test email is sent with `send-sandbox-email`. The other two tools in the group are `get-sandbox-messages` and `show-sandbox-email-message`.

**Sending domains, four tools.** For reading domain information there are `list-sending-domains` and `get-sending-domain`. Adding and removing domains fall to `create-sending-domain` and `delete-sending-domain`.

**How the groups differ.** The operations on offer are not the same for every kind of object. Projects, inboxes and sending domains each have a create tool and a delete tool. Among those three, only inboxes have an update tool, and only inboxes have a clean tool. Projects and sending domains each have a list tool, while the five inbox tools include none. Sending domains and inboxes both have a get tool for a single item, and the three project tools do not.